An on-call operations technician at an online retailer sometimes only needs to look something up in his company's Upbound Platform deployment, and at other times needs to alter it. Before adopting a tool for Claude, he asks whether it is limited to reading or can also make changes.

The Upbound plugin in the Claude marketplace answers this with the skill that it includes, named upbound-hub. Its description begins "Query and mutate Upbound Hub", which covers both of his needs: querying is the reading, and mutating is the changing. Upbound Hub is described there as the central API for an Upbound Platform deployment. To get the skill, he goes to the Upbound plugin's listing, finds upbound-hub under "What's included", and uses the "Add to Claude" link on that page.